**Routines in Claude Code on the web** changed in the Claude Code 2.1.274 release. When the owner's GitHub connection is missing, a routine skips the run and retries for up to 72 hours, instead of being switched off at the first failed check. The same release added a "Compare against" branch picker to a cloud session's diff view, so changes can be diffed against any branch instead of only the base branch.